A US K-12 district technology leader who hopes to hand out Claude logins to students won't find them in Anthropic's free program for verified educators. That program serves educators only, and it leaves student accounts out of the offering. Its name, Claude for Teachers, describes the intended users: the teachers and school staff, not the students in their classes.